**Which Anthropic headers does the Bedrock "get memory store" call accept, and are they mandatory?**

Two headers are defined for the beta Retrieve a Memory Store endpoint on Amazon Bedrock (`GET /anthropic/v1/memory_stores/{memory_store_id}`), and both are marked optional. The first, `anthropic-version`, is a string. The second, `anthropic-beta`, is an array of `AnthropicBeta` values.

Although they are optional, Anthropic's example request for this Managed Agents endpoint sends both of them:

```bash
-H 'anthropic-version: 2026-10-21' \
-H 'anthropic-beta: managed-agents-2026-04-01'
```

Authentication in that example is handled separately, through AWS SigV4 request signing and an `x-amz-security-token` header.